**Q: For my background summarizer I was going to put the "summarize this conversation" instructions in a dedicated system prompt. Isn't that the normal way?**

If the summarizer should share the prompt cache with the main chat, keep the system prompt the same. The Claude Cookbook's session memory compaction recipe (Python Anthropic SDK, `MODEL = "claude-sonnet-4-6"`) does this in `_create_session_memory`, which reuses the chat's system prompt and appends the instructions as a trailing user message:

```python
compaction_messages = [{"role": "user", "content": SESSION_MEMORY_PROMPT}]
response = client.messages.create(
    model=MODEL,
    max_tokens=5000,
    system=self.system_message,
    messages=add_cache_control(messages) + compaction_messages,
)
```

`SESSION_MEMORY_PROMPT` holds the compaction instructions. `add_cache_control` is the recipe's own helper, which places `cache_control` on the last user message and is also used by the main chat call. Prompt caching requires the message prefix structure to be identical between requests.